**Q: I want our Claude apps gateway to accept only real Claude Code traffic. Can I just check the `User-Agent` header, or trust the sign-in token?**

Neither one proves it. A Claude apps gateway sign-in token tells you which developer approved the sign-in; it says nothing about the program now using that token. Claude Code has no client ID or secret of its own when it signs in, so a gateway cannot verify which program is on the other end. `User-Agent` and other request fields are no better, because any client can set them to whatever it likes. They remain useful for routing requests or collecting metrics, but don't treat them as evidence that a request came from Claude Code.